**Q: I have my tool function ready. Which arguments does the Python worker's constructor take, and what starts it?**

For Claude Managed Agents self-hosted sandboxes (beta), build `EnvironmentWorker` from `anthropic.lib.environments` and await `.run()`. This assumes `get_order_status` is your function decorated with `@beta_async_tool`:

```python
import os
from anthropic import AsyncAnthropic
from anthropic.lib.environments import EnvironmentWorker
from anthropic.lib.tools.agent_toolset import beta_agent_toolset_20260401


async def main() -> None:
    environment_key = os.environ["ANTHROPIC_ENVIRONMENT_KEY"]
    environment_id = os.environ["ANTHROPIC_ENVIRONMENT_ID"]
    async with AsyncAnthropic(auth_token=environment_key) as client:
        await EnvironmentWorker(
            client,
            environment_id=environment_id,
            environment_key=environment_key,
            workdir="/workspace",
            tools=lambda env: [*beta_agent_toolset_20260401(env), get_order_status],
        ).run()
```

Start it with `asyncio.run(main())` after importing `asyncio`. The client comes first, followed by the environment ID from `ANTHROPIC_ENVIRONMENT_ID`, the environment key, the working directory and the tool factory. Create the `workdir` directory, `/workspace` here, ahead of time, because it must exist before the worker starts.